**sql-queries: Amazon Redshift tips and LISTAGG**

The sql-queries skill of Anthropic's Data Analyst plugin (anthropics/knowledge-work-plugins) gives six performance tips for Amazon Redshift. It advises designing distribution keys (DISTKEY) for collocated joins and using sort keys (SORTKEY) for frequently filtered columns. Query plans are checked with `EXPLAIN`, and cross-node data movement is avoided by watching for DS_BCAST and DS_DIST. It also says to run `ANALYZE` and `VACUUM` regularly and to use late-binding views for schema flexibility. For string aggregation it shows:

```sql
LISTAGG(column, ', ') WITHIN GROUP (ORDER BY column)
```